# Establishing a Baseline in the Single Agent Loop Kit

Anthropic's single-agent-loop-kit repository is a reference implementation, not maintained, for moving a multi-agent system (a router or orchestrator in front of specialist subagents) toward one agent loop that loads skills and tools on demand. Its skill guides Claude through that work, and Step 1, called Baseline, gets a score for the system as it is today so that every later change has something to beat. The working rule is to reuse the team's evals first and build only what is missing, which can be all of it.

The step opens with a search. Claude looks through eval directories, test suites that call the agent, CI jobs, golden sets, labelled transcripts and dashboards. For each item it notes what is measured and whether the test covers the whole system end to end or a single subagent. The list goes into `single-loop/PLAN.md` under "Evals", together with gaps such as a rule nothing checks or a common path with no task. An empty search is a normal place to start, and Claude writes "none found, built in this step" and continues.

Among existing evals, end-to-end task completion, meaning whether the request actually got done, serves as the main metric. A rubric on the final answer is also used, as a good starting point for answer quality. When an end-to-end eval turns up, Claude asks the person which eval is the main metric and settles that before any money is spent.

Comparing designs requires one shared end-to-end set, and the kit considers ten good tasks enough to start. If the existing evals do not supply that, whether because there are none or because they test only a part, the Baseline step builds the set with the person.